**Rate limit changes in the Python SDK during September 2026**

Rate limit data in the Anthropic Python SDK changed twice within ten days. On 2026-09-18, rate limits gained a group that carries a display name, exposed as `group` with `display_name`; version 1.7.0 made this change and marked `group_type` as deprecated. On 2026-09-28, workspace rate limits received two additions in version 1.9.0, named `source` and `include_inherited`.